Kenji, a freelance web developer, learns best by reading working code. A client has asked whether an assistant that reads files and runs commands could be built into their product, and Kenji wants to study complete applications on his own laptop before quoting the job. So far he has been stitching together fragments from forum posts.

Example agents built with the Claude Agent SDK are published on GitHub in the repository `anthropics/claude-agent-sdk-demos`, at https://github.com/anthropics/claude-agent-sdk-demos. The Agent SDK is the Python and TypeScript library that lets a developer embed Claude Code's agent in their own application, and an agent is an application that completes a task by planning its steps and calling tools. The projects in that repository are demo apps for local development, which matches what Kenji wants: examples to explore on his own machine.